**Is there anything in the Claude marketplace for working with Checkly monitoring?**

Yes. The Claude marketplace lists a plugin called Checkly, at claude.com/marketplace/plugins/checkly. Its listing describes it as "Checkly skills for creating, testing, and managing monitoring checks with AI coding agents." In practice, that means the plugin bundles skills, which are packaged instructions an AI coding agent can draw on, and these ones cover the work of building monitoring checks, trying them out and looking after them. The marketplace page carries an "Add to Claude" button for the plugin.